**Q: We push Claude Code policy centrally. I figured `ConfigChange` hooks with the `policy_settings` matcher catch every managed update. Right?**

No. The `policy_settings` matcher covers changes to `managed-settings.json` or a file in `managed-settings.d/` on the machine. Other delivery routes take effect without running `ConfigChange` hooks at all:

* Server-managed settings, both when they arrive and when they refresh
* Updates to macOS managed preferences
* Updates to Windows registry policy
* On WSL with `wslInheritsWindowsSettings`, a changed Windows-side managed settings file, which Claude Code picks up on its policy poll

If your policy reaches users through one of these routes, a `ConfigChange` hook won't tell you that it was updated.